**How to set up Cowork usage tags in Claude Desktop**

Cowork usage tags are labels that people fill in on their Cowork projects so that usage can be viewed by tag. They are a beta feature, available to organizations that run Claude Desktop on a third-party cloud. The setup below is an admin's job.

**Step 1: Define the tags.** Setup begins in the Claude Desktop configuration. Add your tag definitions there with this key:

`usageTags`

**Step 2: Consider a list of values.** You can set a list of values for a tag. People then pick a value from the list that you supplied.

**Step 3: Consider requiring a tag.** You can also make a tag a condition of starting work, so that it is required before someone creates a Cowork project.

**Step 4: Look for the values in your telemetry.** Once the `usageTags` key defines your tags, your organization's telemetry collector gets the tag values of every Cowork project together with that project's usage.

The steps differ in kind. Defining tags with `usageTags` is the starting point, and delivery of tag values to the telemetry collector follows from it. The list of values and the requirement at project creation are additional controls that an admin can choose to set. The first shapes what people enter for a tag, and the second governs when they have to enter it.